**Q: Two-step verification is already on for my Google account. How do I actually create the special Gmail password that Anthropic's Email Agent Demo wants, and can I look it up again later?**

You cannot view it a second time, so copy it as soon as it appears. To generate the Gmail App Password:

1. Go to myaccount.google.com/apppasswords.
2. Select "Mail" from the dropdown.
3. Select your device, or choose "Other" and name it "Email Agent".
4. Click "Generate".
5. Copy the 16-character password right away.

Paste it into `EMAIL_PASSWORD` in the `.env` file of the Email Agent Demo, Anthropic's sample email client built on Claude and the Claude Code SDK. It takes the place of your regular Gmail password there. Because the demo keeps credentials in plain text, run it only on your personal machine.